Kenji's team builds a Vue dashboard for real estate agents. The product manager wants the video call in a resizable panel on the right, with property listings staying on the left, and the team writes everything with async/await.

The Zoom plugin's zoom-meeting-sdk-web skill recommends Component View of the Zoom Meeting SDK for Web here. Component View is the embeddable option, and the skill names four situations for it: the meeting must sit in a specific area of the page, the app is built in React, Vue or Angular, Promise-based async/await syntax is wanted, or custom positioning and resizing is required. Kenji's project meets all four.

```javascript
import ZoomMtgEmbedded from '@zoom/meetingsdk/embedded';

const client = ZoomMtgEmbedded.createClient();
```

Client View, the other option, takes over the full page and uses callbacks, which would not fit the side-panel design.